**We're going to run Claude Code Action through Amazon Bedrock. I assumed I could authenticate some other way than OIDC if I wanted. Is that right?**

No. In Claude Code Action, Amazon Bedrock uses OIDC (OpenID Connect) authentication exclusively, and the same holds for Google Vertex AI and Microsoft Foundry. The documentation for `anthropics/claude-code-action` lists OIDC as the only authentication route for these three cloud providers, so a Bedrock workflow has to be set up around it. Of the four methods that the action's cloud providers guide lists, only the direct Anthropic API, the default, is shown without OIDC; its example passes an API key through the `anthropic_api_key` input.